Guests at a lakeside hotel message a concierge bot written in C#, often with two requests at once, such as the weather and a quick sum. Its developer wrote a loop that resends the conversation after each function result, and she wants to delete it.

The tool runner, in beta in the Claude API's C# SDK, runs tools when Claude calls them and manages conversation state. With `getWeatherTool` and `calculateSumTool` already defined as `BetaRunnableTool` objects:

```csharp
var runner = client.Beta.Messages.ToolRunner(
    new MessageCreateParams
    {
        Model = Model.ClaudeOpus5_6,
        MaxTokens = 1024,
        Messages = [new BetaUserMessageParam { Content = "Weather in Geneva? And 40 + 85?" }],
    },
    [getWeatherTool, calculateSumTool]
);

await foreach (var message in runner)
{
    Console.WriteLine(message);
}
```

The message parameters come first, and the tools follow as their own second argument. `await foreach` yields the messages. If she needed human approval, custom logging or conditional execution, a manual loop would be the right choice instead.